**Finding which Managed Agents session a span belongs to**

To tie an OpenTelemetry span back to its Claude Managed Agents session, read the session ID from the string attribute `anthropic.session.id`. A method that works on no single session has no ID to record, so its span comes without the attribute. A filter on `anthropic.session.id` therefore won't match a span such as `anthropic.sessions.list`, whose method isn't aimed at one particular session.